**Strip earlier reasoning from a retry, or keep it?**

Deleting earlier reasoning from a hand-written retry makes the match fail if that retry carries a credit token to redeem fallback credit, so the content must go out exactly as it was. A tokenless retry allows either choice, and retaining the content is right whenever the new model can read it, as some models can for Claude Haiku 5.5. Developers using client-side or server-side fallback have nothing to do. These Claude API rules apply to `thinking` and `redacted_thinking` blocks alike.